Two files worry the developer of a beekeeping supply shop's order assistant: a long shipping-zone chart and a 600-line Python program that prices parcels. He assumes that handing both to Claude means paying context for both on each order.

Bundled in an Agent Skill, neither costs any tokens until it is accessed. Files packaged beside a Skill's `SKILL.md` are Level 3+ resources, and they load as needed. What enters context on access depends on the kind of file. A reference file like the zone chart loads into context when Claude reads it. A script like the parcel pricer runs through bash, and only its output enters context, so the 600 lines never do.

With `claude-sonnet-4-6` on the Messages API, he lists the Skill's `type` and `skill_id` in `container.skills` and includes the code execution tool.